**Keeping the changelog next to the version**

Grace leads a support tooling team on Claude Enterprise. She has been recording what each published package contains in a separate spreadsheet, which drifts out of date and which few colleagues open.

When she uploads through Create Plugin in the Claude Plugins API (`POST /v1/organizations/plugins`), she can send that text in the optional `release_notes` form parameter:

```
-F 'release_notes=First version: refund and escalation skills.'
```

The notes are stored with the version and shown in its version history in claude.ai, so the description sits beside the thing it describes. The limit is 5,000 characters, and Grace trims longer write-ups before sending them.

The request needs an Admin API key with the `write:plugins` scope. Claude Console organizations and organizations with HIPAA readiness enabled do not have the Plugins API.